A home baker planning a wedding cake cannot recall what she has stored about her oven's quirks and her usual flour supplier. She wants to see her saved notes, and then get a baking schedule that takes them into account.

With the Configure Memory plugin added to Claude, both steps happen in conversation. Her saved memories sit in a Configure profile. If she asks Claude what's in that profile, Claude shows it to her. When she then asks for help that depends on something she saved, such as a schedule adjusted for an oven that runs hot, Claude can search the profile for the relevant memory. According to the plugin's marketplace listing, Configure receives the words Claude searches for, and it never receives the conversation around them.